Wedding planners at a small agency want Claude to pull client details from a CRM that logs in with signed tokens. Their developer provisions everything from Python and needs the new login's ID for later changes.

The Claude Tag API (beta, Claude Enterprise organizations only) adds an `oauth2_jwt_bearer` credential to a Bundle. In the Python SDK, the Bundle ID is the first positional argument:

```python
from pathlib import Path
import anthropic

client = anthropic.Anthropic()

credential = client.beta.organization.claude_tag.bundles.credentials.create(
    "capp_011CZkZjLP1cWxj5EtMmdgbq",
    display_name="Customer records",
    allowed_hosts=["crm.example.com"],
    auth={
        "type": "oauth2_jwt_bearer",
        "private_key": Path("private-key.pem").read_text(),
        "token_endpoint": "https://login.example.com/oauth2/token",
        "issuer": "crm-client",
        "audience": "https://login.example.com",
    },
)

print(credential.id)
```

The request needs an Enterprise Admin API key, and `private-key.pem` must hold an unencrypted RSA key. `credential.id` holds the new ID, which starts with `apc_`. With `path_prefixes` omitted, every path on `crm.example.com` gets the credential.